How many splits fit in one request? A developer at a coffee roaster is building a report picker that caps every selection at five items, labels included, and users find it too strict. Claude Platform's usage and cost reports (beta, header `analytics-usage-cost-2026-08-24`) keep two separate counts in `group_by`. Project tags and chat and session tags (`tags.claude_apps[<key>]`) share a limit of five tags. Neither kind counts toward the API's limit of five dimensions, while `claude_project_id` does.

Three project tags plus two chat and session tags use up the tag limit and still leave room for `model` and `claude_project_id`. A sixth tag of either kind returns a `400` error. That mixed request also falls under the limits for grouping with another dimension: at most 3 days, `time_bucket_width` of `1d` or not set, and `ending_at` required because `model` is present.